**Questions before any work appears**

Victor, a school administrator, hands over the job of drafting next term's staff schedule. He expects a draft and sees a question about which set of room assignments to follow. His first thought is that something went wrong.

This is normal in Claude Cowork. Most non-trivial tasks start with Claude asking a clarifying question or two, which is how it closes gaps in context before work begins. When chatting, a person collaborates as they go and context shows up turn by turn. When a task is delegated to Cowork, Claude goes off and returns with a completed artifact, here the schedule itself. Anything that might trip it up therefore surfaces as a question first.

Victor should answer specifically, naming the room assignments that apply, so that Claude builds the schedule on the right basis.